**Q: We turned on resumption for our beta streams in the Anthropic TypeScript SDK. A block got cut off mid-output, my `contentBlock` handler never ran for it, and it's missing from `content`. Where did it go?**

It moved to a separate event and a separate field. On beta streams only, with `resumption` enabled and the `resumption-2026-10-08` beta, a content block that was cut off fires `incompleteContentBlock` in place of `contentBlock`, the event that normally signals a finished block. The listener receives a `BetaIncompleteContentBlock`. The block also moves from the message's `content` to its `incomplete_content`.

```ts
// stream is a beta MessageStream with resumption enabled
stream.on('incompleteContentBlock', (content) => {
  console.log('cut off:', content); // BetaIncompleteContentBlock
});
```

Code that reads only `content` will not find the cut-off block, so check `incomplete_content` too.